To test her freight-tracking tool offline, a developer writes a fake reply for the moment a user aborts a bulk shipment-notes job on Claude. Her mock includes a finish time and a download link, which is wrong.

The cancel endpoint of the Message Batches API, which handles Messages requests asynchronously in bulk, answers with a batch still winding down. The documented example response is:

```json
{
  "id": "msgbatch_013Zva2CMHLNnXjNJJKqJ2EF",
  "type": "message_batch",
  "processing_status": "canceling",
  "request_counts": {
    "processing": 2,
    "succeeded": 0,
    "errored": 0,
    "canceled": 0,
    "expired": 0
  },
  "ended_at": null,
  "created_at": "2024-09-24T18:37:24.100435Z",
  "expires_at": "2024-09-25T18:37:24.100435Z",
  "cancel_initiated_at": "2024-09-24T18:39:03.114875Z",
  "results_url": null
}
```

Her mock should set `processing_status` to `canceling` and give `cancel_initiated_at` a timestamp. Both `ended_at` and `results_url` stay `null`. In `request_counts`, the two requests are still under `processing`, and the `canceled` count is 0.